If Claude stops generating in order to call a tool, the Messages API sets the response's `stop_reason` field to `"tool_use"`. The next move belongs to the application: execute the tool, then send back what it produced. A server tool call whose result block is still missing at this point gets completed in a later response. This handling assumes that the beta Resumable Messages feature, which has its own procedure, is off.